What a test needs to read determines how much setup it takes. Pulling chats, files, projects, or sessions from the Compliance API calls for a Compliance Access Key and a Claude Enterprise sandbox organization, which is linked to a Claude Console organization under a shared parent so that all endpoints can be exercised. Reading only organization events from the Activity Feed requires less, namely a new Admin API key in an eligible standalone Claude Console test organization.